A seller keeps control over what reaches Common Room when a call is logged, because no update is saved until they approve it. Claude groups the proposed changes by record, so a single approval covers each group. Afterwards the seller hears which items were written and which were rejected and why, followed by an offer to add attendees to a segment or draft a follow-up email with compose-outreach. This approval flow belongs to the Common Room plugin's call-prep skill.